**Troubleshooting: 409 on a Managed Agents agent update**

**Symptom.** A call to `POST /v1/agents/{id}` in Claude Managed Agents fails with a 409. Sometimes the confusing part is that the values in the request are identical to what the agent already holds.

**Cause.** The request included `version`, and that number is not the agent's current version. Supplying `version` (an integer that must be >= 1) turns on optimistic concurrency: the update goes through only if the agent is still at the version the caller names. The check is on the number alone, so a stale `version` draws a 409 even if applying the fields would have changed nothing.

**Fix.** Re-read the agent and retry. `GET /v1/agents/{id}` gives the latest number in `.version`; review the current configuration, then send the update again with that number. Afterwards, store the `version` from the `agents.update()` response beside the `agent_id` so the next update starts from a fresh value.

**Would dropping `version` solve it?** The field is optional, and an update without it is applied unconditionally, so this 409 goes away. The cost is that concurrent writers overwrite each other: whichever update is most recent replaces the other, and neither caller sees an error. For interactive callers, sending `version` is the recommended default. Omitting it suits a hand-rolled sync loop that owns the agent, for example a CI script that pushes checked-in agent definitions with `agents.update()`.